The spreadsheet at a warehouse robotics company has one row per Claude feature in use and a column headed "under our key?". A developer has been filling in "yes" for every early-access feature that Anthropic doesn't mention, reasoning that silence means nothing changes.

Those cells should say "unconfirmed". Beta and research preview features that don't appear in Anthropic's coverage listing for customer-managed encryption keys (CMEK) on Claude Platform might not be covered by the key. Some early features are named as covered, such as Claude Managed Agents (beta) memory stores (beta) and dreams (research preview), but an unnamed one can't be assumed to follow them.

The list of features that CMEK turns off or changes is also not exhaustive. Review it with the team before setting up CMEK, and compare it with the spreadsheet's rows.